The `anthropic-user-profile-id` header has no valid use in message reads on Claude Platform on AWS or Claude Models on Google Cloud (Anthropic managed). On both platforms, leave it out of every read sent to the Safety Cases API, the beta API for reading the flagged messages in a Safety Case from Anthropic. A read that includes the header fails.